`aws sts assume-role-with-web-identity` is the command that the Amazon Bedrock job example for Claude Code GitLab CI/CD (beta) uses to get temporary AWS credentials at runtime. The job writes its OIDC token, `GITLAB_OIDC_TOKEN`, to a file, passes that file to the command, and uses `jq` to export three credential variables from the JSON result.

```yaml
    - export AWS_WEB_IDENTITY_TOKEN_FILE="/tmp/oidc_token"
    - printf "%s" "$GITLAB_OIDC_TOKEN" > "$AWS_WEB_IDENTITY_TOKEN_FILE"
    - >
      aws sts assume-role-with-web-identity
      --role-arn "$AWS_ROLE_TO_ASSUME"
      --role-session-name "gitlab-claude-$(date +%s)"
      --web-identity-token "file://$AWS_WEB_IDENTITY_TOKEN_FILE"
      --duration-seconds 3600 > /tmp/aws_creds.json
    - export AWS_ACCESS_KEY_ID="$(jq -r .Credentials.AccessKeyId /tmp/aws_creds.json)"
    - export AWS_SECRET_ACCESS_KEY="$(jq -r .Credentials.SecretAccessKey /tmp/aws_creds.json)"
    - export AWS_SESSION_TOKEN="$(jq -r .Credentials.SessionToken /tmp/aws_creds.json)"
```